**Q: For threat modeling with Claude, I assume we sit our architect down for the interview first and let the model read the code afterward?**

The order is the reverse. Anthropic's guide "Using LLMs to secure source code" (May 27, 2026) says to run the bootstrap step first, in which the model drafts a threat model from code, docs and vulnerability history, so the interviewee starts from a draft. In the second step the model interviews someone who knows the system well, and the guide suggests Shostack's four questions: What are we building? What can go wrong? What are we doing about it? Did we do a good job? The interview is optional, but it adds context the model can't get from the code or docs, which improves the threat model.